`resumption` turns on Resumable Messages for a Claude request, and it excludes fallback credit tokens. Fallback credit is the Messages API beta that discounts retrying a refused request on another model. A request with `resumption` on can't send `fallback_credit_token`. If such a request is refused, both `fallback_credit_token` and `fallback_has_prefill_claim` come back as `null`. The resumption token gives the same credit when you retry on another model.